Client-side fallback, a beta middleware through which the Claude SDKs retry refused Messages API requests, covers the Claude Mythos family unevenly on these platforms:

- Amazon Bedrock: Mythos 5.1 and Mythos 5.
- Amazon Bedrock (bedrock-runtime): Mythos 5.2 and Mythos 5.1.
- Claude Platform on AWS: no Mythos models listed.
- Microsoft Foundry (hosted on Azure): no Mythos models listed.